**What would five sensible steps be for a literature-review Agent Skill with no scripts, and where does citation checking fit?**

Anthropic's research synthesis example supplies a checklist for Claude to copy and track:

```
Research Progress:
- [ ] Step 1: Read all source documents
- [ ] Step 2: Identify key themes
- [ ] Step 3: Cross-reference claims
- [ ] Step 4: Create structured summary
- [ ] Step 5: Verify citations
```

Citations come up twice. During Step 3, Claude confirms that each major claim appears in the documents and notes which one supports each point. Step 4 arranges the findings by theme. Step 5 checks that every claim references the correct document, and incomplete citations send the workflow back to Step 3. None of this requires code; the checklist pattern works for any complex, multistep process.